**Where are the deltas for the advisor's result?**

*My stream parser builds every block by accumulating deltas, and the advisor's advice always comes out empty. What am I missing?*

There are no deltas to accumulate for that block. When a call to the beta advisor tool on the Messages API finishes, the whole `advisor_tool_result`, which holds the advisor model's guidance, is delivered in one `content_block_start` event. Read the content from that event directly. The executor, the model carrying out the task, then goes back to streaming its output.

For token counts, watch for the `message_delta` event that follows. It carries a refreshed `usage.iterations` array that reflects the tokens the advisor used.